A junior consultant has been told to brief a client on recent thinking about natural gas supply, and older reports would only clutter the brief. He needs a way to search by topic and keep the results to a time window.

Ask Analytics, the connector that links Claude to Rystad Energy's analytics library, handles this. It finds relevant Rystad documents by query, and date filters can be applied. The filters are optional, so a search can also run without one. For the documents it finds, the connector returns their key content along with their metadata, the descriptive information about each document. The connector's tools include `get_relevant_documents`. The consultant's firm needs an active Rystad Energy subscription with the Ask Analytics entitlement.